During initial setup of a Claude for Government tenant, an administrator can assign seats to every organization and may also set a spend cap for each one. The seat count entered at this stage applies to the first seat tier alone; managing seats tier by tier happens on the full **Seats** page once setup is over. A cap is not final, since the tenant **Billing** page allows later changes. In the tenant setup wizard, this initial assignment is made on the **Seats and spend caps** step.